A paralegal at a publishing house tried a quick contract review before his team had entered its own positions, and his supervisor asks what assumptions sat behind the result. He had used provisional mode in the vendor-agreement-review skill, part of the commercial-legal plugin in Anthropic's anthropics/claude-for-legal repository. That mode applies when the practice profile isn't configured and the user says "provisional." The skill then has Claude run the review normally on generic defaults: middle risk appetite, lawyer role, US jurisdiction and no playbook. The reviewer note and every finding block are to be tagged `[PROVISIONAL]`. The output ends with a note beginning "That was a generic run against default assumptions." and recommending `/commercial-legal:cold-start-interview` for output calibrated to the team's playbook, jurisdiction and risk appetite.